**Cross-session message delivery timing**

Delivery of a cross-session message in Claude Code, text sent by Claude from another of your sessions, depends on what the receiving session is doing. During an active turn, the receiving Claude reads the message between tool calls. When the receiving session is idle, Claude Code starts a new turn with the message. Messaging requires Claude Code v2.1.224 or later on macOS and Linux, or v2.1.234 or later on native Windows.